The Anthropic Software Directory Terms contain an indemnification clause. A person or company that submits Software (an MCP server, Skill folder, plugin, app, or other software, container, or data) for inclusion in an Anthropic directory, repository, surface, or similar offering agrees to indemnify Anthropic and hold it harmless from any claims, damages, or liabilities arising from or related to that Software or to users' interactions with it.